Which file takes the SMTP configuration on self-hosted Claude Managed Agents depends on how the server was set up. Someone who followed the quickstart and uses its mock sign-in provider has a specific file to edit when adding `mail.host`, `mail.from`, `mail.recipients` and the related settings for risk detection alerts. That file is `compose.config.oidc.yaml`.